An analyst's script, which Claude runs for him, stopped reaching a data site it fetched last week. Mei, the platform engineer he turns to, suspects a change to either network access as a whole or the list of permitted domains. The Claude Compliance API reports these as two separate update types. She calls `GET /v1/compliance/activities` and inspects the `updates` array of `ClaudeOrganizationSettingsUpdated` activities. `code_execution_network_egress_enabled` records a change to the code execution network access setting, with boolean or null values. `code_execution_domain_allowlist_changed` records a change to the code execution domain allowlist, with `current_value` and `previous_value` as arrays of strings or null.

```json
{
  "type": "code_execution_domain_allowlist_changed",
  "previous_value": ["data.example.com", "files.example.com"],
  "current_value": ["files.example.com"]
}
```

Comparing the two arrays tells Mei which entry was removed.